Writing a handover checklist for a landscaping company's crew-routing assistant, an engineer has four sticky notes and no agreed order for them. One says "delete the storage entry at Anthropic," and a colleague fears it will erase the files in the company's Amazon S3 bucket.

That entry is the External Storage in the Claude Admin API. It is Anthropic's record of a customer-owned bucket used with Enterprise Frontier Safeguards (EFS, in beta), so deleting it removes the record and leaves the bucket in place. The notes belong in this order:

1. Detach the bucket from each workspace.
2. Keep the bucket while it drains.
3. Delete its External Storage.
4. Remove Anthropic's access.

The delete is therefore third, and Anthropic's access stays in place until that delete has finished.